Ten days of an analyst's work now takes half an hour, one nonprofit said of its data analysis. Its example was identifying places where women have to cross borders to reach care, a finding that it says exposes unmet need. The organization attributed the change to Claude, and Anthropic features the statement on its Claude for Nonprofits page.